AWS's CountTokens API became the source of token counts behind a Claude apps gateway on Amazon Bedrock in Claude Code 2.1.295. Before that version, the gateway got the counts from a one-token model request. Claude Code's `/context` command and large file reads use these counts. Using the API requires a grant of this permission:

```
bedrock:CountTokens
```